**I want to log how many tokens each PDF question to Claude uses. Does the Messages API response include that, and what does the reply look like?**

It does. The response carries Claude's analysis as text blocks in `content` and reports token consumption in `usage`, as `input_tokens` and `output_tokens`. Here is a sample reply from `claude-opus-5-6` about a PDF:

```json
{
  "id": "msg_01Hfp8YuFjQ55VgWbpdHDehB",
  "type": "message",
  "role": "assistant",
  "model": "claude-opus-5-6",
  "content": [
    {
      "type": "text",
      "text": "This document is an addendum to the Claude 3 model card, reporting updated evaluation results. The key findings include..."
    }
  ],
  "stop_reason": "end_turn",
  "usage": {
    "input_tokens": 45000,
    "output_tokens": 300
  }
}
```

For your log, record the two numbers under `usage`. In this example the request consumed 45000 input tokens and 300 output tokens.